Emails left unprocessed for weeks, growing backlogs and stalled customer projects were the result of manually processing updates that hundreds of utility companies sent throughout the day. The load came from roughly 5,000 permits a month, each filed through a utility's or municipality's own website, forms and approval process, and each producing inspection communications, receipt confirmations, payment requirements, correction requests and approval notifications. Anthropic's case study describes this as the situation at the solar installer Freedom Forever before it automated permit email with Claude.